Windsor.ai for Social Media, a connector in the Claude marketplace for organic social content, exposes 18 tools:

```
contact_windsor
create_custom_field
create_destination_task
execute_action
get_connector_authorization_url
get_connector_connect_info
get_connectors
get_current_user
get_custom_fields
get_data
get_destination_setup_info
get_destination_tasks
get_destinations
get_fields
get_options
get_subscription_url
get_windsor_login_url
list_actions
```

The connector works with Instagram, Facebook, TikTok, YouTube, LinkedIn, Threads and Google Business Profile accounts, offering both reports and changes on those platforms.